# Help-desk ticket: no HIPAA compliance card in the Claude Console

**Product:** Claude Platform on AWS
**Reported by:** Tomas, platform team

**Tomas:** We accepted our private offer this morning. I can't see the **HIPAA compliance** card.

**Help desk:** A delay is normal, because the card can take a day or more to appear after acceptance. While you wait, confirm the other two requirements for enabling HIPAA readiness in the Console: you must sign in with the Admin role, and the organization must not have a Zero Data Retention (ZDR) arrangement.

**Tomas:** I'm an Admin, but this organization has ZDR. Our other Anthropic organization already has HIPAA readiness. Does that count?

**Help desk:** It doesn't carry over between Anthropic organizations. With ZDR in place, you need a separate organization in another AWS account, and that one needs an active private offer of its own.

**Tomas:** Can we try it on one workspace and switch it off later?

**Help desk:** Neither is possible. HIPAA readiness covers the whole organization, and it is permanent once enabled, so no administrator can disable it. Before enabling, read the feature eligibility table and the list of what HIPAA readiness does not cover. Anthropic's HIPAA Implementation Guide at trust.anthropic.com/resources sets out the requirements, the covered features and the points to confirm with your account representative.

**Tomas:** What if the card never appears in the new organization?

**Help desk:** Contact your Anthropic account representative or the Anthropic sales team. The same contacts handle organizations that don't meet the requirements.

**Status:** Waiting on the second AWS account.